**Q: I'm new to Zoom's SDKs and a bit lost on auth. Surely one token is enough for a Linux bot that transcribes meetings?**

The "Transcription Bot (Linux)" guide in the partner-built Zoom plugin for Claude uses two tokens, each with its own purpose. The JWT token authenticates the Zoom Meeting SDK, and it is generated from the app's client ID and client secret. The guide shows that request going to a placeholder auth service of your own:

```bash
curl -X POST https://your-auth-service.com/generate-jwt \
  -d '{"client_id": "YOUR_CLIENT_ID", "client_secret": "YOUR_CLIENT_SECRET"}'
```

The OBF token is the second one, and it is for joining external meetings. It comes from the Zoom REST API. In the C++ code, the JWT token is used at SDK authentication and the OBF token is passed when the bot joins the meeting.